**Q: Where do I turn features on or off and set limits on the cart for Anthropic's commerce-agents shopping agent? I haven't found a settings object yet.**

The object you want is `ShoppingAgentConfig`, defined in `config.py` of the `shopping_agent` package (`shopping-agent/core` in anthropics/commerce-agents). It holds four kinds of settings:

- capabilities and domain rules
- the system switches, whose names follow the pattern `enable_*`
- cart caps
- grounding lexicons

Every deployment constructs a `ShoppingAgentConfig`. It is one of the two things a business provides, the other being an implementation of `StorefrontBackend` from `backend.py`. The rest of the package is consumed as is, so the switches and cart caps are set through this configuration object.